The platform lead at a logistics firm has to explain to her managers how much access a question-answering bot in Slack should have, and she wants one comparison they already understand.

Anthropic's data team offers one in its August 13, 2026 article on Claude Tag: a data analytics agent in Slack is "a shared read replica of your governed warehouse," and the team tries to scope it as such. It is shared because Claude Tag queries as a service account, so anyone in the channel can ask about whatever that account reads.

At Anthropic, the scoping is concrete. The service account can read the output tables of the semantic layer, which holds the governed definitions analysts use, and the curated marts feeding them. It cannot read raw event streams, staging schemas, or personal sandboxes. A data-team member decides which channels Claude joins, and every query is labeled.